# Briefing: Reported Results at ChatPlace

**Company.** ChatPlace, an EMEA software startup led by CEO Ilia Pankratov, runs an AI growth platform for creators who work primarily from a phone, among them bloggers, coaches, fitness trainers, beauty experts and small business owners. Anthropic's case study puts its audience at 100,000 monthly active users, for whom its products analyze Instagram accounts and put content production, audience communication and lead conversion on autopilot.

**User growth.** The case study reports 2x user growth in the two months after the launch of Virale, ChatPlace's AI content agent. Part of that growth came from reactivating users who had churned because of content creation friction.

**Creator outcomes.** Active creators report saving 15-20 hours per week across content production and the management of direct messages (DMs). They also report revenue increases of 15-40%, attributed to consistent posting and faster lead response.

**Internal use.** Engineering velocity is roughly 3x faster, by ChatPlace's account, with Claude Code working across architecture, code generation, debugging and documentation. The marketing team produces ChatPlace's own content with Virale, and customer support runs on Claude connected to the live backend. "We built the tools, and we run on them ourselves," Pankratov said.

**Plans at the time of the case study.** Video was the stated next step: generating short-form Reels from the same conversation that produces a carousel post. ChatPlace was also working on knowledge retrieval architectures as AI Agent, its product for DMs and comments, scales across thousands of concurrent accounts and millions of conversations. The aim was to surface the most relevant context from large, multi-account databases without sacrificing response quality or speed.